How a Claude Managed Agents self-hosted worker ends affects later memory store mounts. A signal that the entrypoint turns into cancellation lets the SDK worker (Python, TypeScript or Go) upload its changes, whereas a kill can leave the store's local directory in place. Deleting that leftover directory is the fix, at the cost of whatever unsynced edits it held. The worker names the directory when it logs the error `something already exists at the memory store's path`.